The box-office team at a regional theater runs a seat-question chatbot on Claude, and its tech lead wants a written routine for managing members from the terminal. For a person with the admin role in a Claude Console organization, the latest `ant` CLI offers a sign-in with the `org:admin` scope, which permits changes across the organization. The routine has four steps, in this order:

```bash
ant profile list
unset ANTHROPIC_API_KEY
ant auth login --profile admin --admin
export ANTHROPIC_AUTH_TOKEN=$(ant auth print-credentials \
  --profile admin --access-token)
```

Step one reveals the active profile, marked by an asterisk, so it can be restored later. Step two stops the key from overriding the token. Step three signs in under a separate profile named `admin` and makes it active, in other shells too. Step four exports the token. Since environment variables change, a shell reserved for administration is the place to run them.